**Worked example: a month-end close with the Finance & Accounting plugin**

The README of Anthropic's Finance & Accounting plugin (repository anthropics/knowledge-work-plugins) walks through a close for the sample period 2024-12 in six commands:

```
/journal-entry ap-accrual 2024-12
/journal-entry prepaid 2024-12
/journal-entry fixed-assets 2024-12
/reconciliation cash 2024-12
/reconciliation accounts-receivable 2024-12
/income-statement monthly 2024-12
```

The first three lines prepare entries. `/journal-entry` generates accruals, fixed asset entries, prepaids, payroll and revenue entries with proper debits/credits and supporting detail. Here it generates the accounts payable (AP) accrual entries, amortizes prepaid expenses and books depreciation.

Lines four and five reconcile accounts. `/reconciliation` compares general ledger (GL) balances to subledger, bank or third-party balances and identifies reconciling items. The `cash` run reconciles bank accounts, and the `accounts-receivable` run reconciles the accounts receivable (AR) subledger. The last line generates the profit and loss statement (P&L) with flux analysis.

Several of the plugin's skills cover the same ground. `journal-entry-prep` holds preparation best practices, standard accrual types, supporting documentation requirements and review workflows. `reconciliation` holds the methodology for GL-to-subledger, bank and intercompany reconciliations, including how reconciling items are categorized and aged. `close-management` covers the month-end close checklist, task sequencing, dependencies, status tracking and common close activities by day.

According to the README, the plugin does not give financial, tax or audit advice, and qualified financial professionals should review all outputs before they are used in financial reporting, regulatory filings or audit documentation.